**`run_subagent(model: str, prompt: str) -> str`**

`run_subagent(model: str, prompt: str) -> str` takes one workflow subtask and works through it as a small nested agent loop in Anthropic's Python orchestration mode example for the Claude API. It sends no more than `MAX_SUBAGENT_TURNS` requests, each offering two tools: bash and `report_findings`, the custom tool that files the final report. Exhausting the turns raises no exception, and the function returns "(subagent hit the turn limit before finishing)". Bash commands in this example run without a sandbox.

```python
for _ in range(MAX_SUBAGENT_TURNS):
    ...  # each request passes tools=[BASH_TOOL, REPORT_TOOL]
return "(subagent hit the turn limit before finishing)"
```